**Q: I kept a plugin hidden in our Claude organization's marketplace while uploading several drafts. When I make it available, people only see the latest version, right?**

No, they can see more than that. In a Claude Team or Enterprise marketplace, the installation preference covers the whole plugin and can't be set per version. Once you move the plugin from "Not available" (hidden entirely) to any other setting, the members who gain access can also open its earlier versions, and that includes the drafts you added while it was hidden. The same thing happens when you give additional groups access on an Enterprise plan. Look through the plugin's version history before you open it up, because those older versions become readable along with the current one.